How often Claude checks in, how frequently it starts new working threads and how much detail each update carries can all be changed by asking. Claude keeps track of the user's working and communication style as well as facts about the project. A release moved to Friday, the reason an export was dropped and the person to consult before touching the billing service are the illustrations Anthropic gives. These abilities are part of redesigned Claude projects in Claude Code.